A product director preparing a toy launch presses the legal team for a yes or no: will shoppers mix up this name with someone else's? The team's first-pass tool, `/ip-legal:clearance` in the ip-legal plugin of Anthropic's claude-for-legal repository, does not conclude on likelihood of confusion. Its memo says "This skill does not conclude" and uses one of three statements instead:

- "Similar marks found; attorney confusion assessment required before adoption."
- "No similar marks found in the databases searched; full clearance required before adoption."
- "Factors cut both ways; attorney judgment required."

The skill explains that likelihood of confusion depends on factors a structured triage cannot fully assess, so it needs attorney judgment. The second statement is allowed only if a real database search was run. The director's answer must come from a registered trademark attorney.